Comparing two snapshots of November 2026, an analyst at a wind farm operator sees different Claude costs for several projects and needs a quick way to explain the change to finance.

The organization's total is the place to look. Past months in Usage and Cost Analytics API reports by project (beta, header `analytics-usage-cost-2026-08-24`) can change, and there are two causes to start with:

* **Usage and cost changed.** This applies if the total changed too. Figures can shift later under the API's data freshness rules.
* **Usage moved between projects.** Some usage from before December 15, 2026 (UTC) can change projects. A move leaves the organization's total as it was.

She gets the total by sending the same request without its group-by values, then compares it with the earlier snapshot's total.